"Describe the run first, then wait for my approval" is the kind of instruction that gives you a look at a plan before many agents begin working in Claude Managed Agents (beta). The instruction is needed because the platform has no built-in checkpoint there. In the same turn that the agent writes its workflow, the program that coordinates other agents, it also starts the workflow run that executes that program.